Escape-room designers use a Python tool that asks Claude to check whether a chain of puzzles can be solved. The developer wants Claude to reason through each chain, and has been finding out whether a model allows this by sending a trial request and watching what happens.

A lookup in the Claude Models API replaces the trial. The feature is adaptive thinking, and its support flag is nested inside the model's `capabilities` object. That object may be `None`, so the Python SDK code reads the flag inside a guard:

```python
m = client.models.retrieve("claude-opus-4-8")
if caps := m.capabilities:
    print(caps.thinking.types.adaptive.supported)
```

The `:=` operator assigns `m.capabilities` to `caps`, and the block is skipped when the value is `None`. The answer sits at the leaf attribute, `.supported`. For Claude Opus 4.8, the Models API reports adaptive thinking as supported.